**Batch pricing on the Claude API: a textbook passage**

Some ways of cutting Claude API spending lower the bill without lowering output quality, while others give up capability in exchange for savings. Batch processing belongs to the first group. Requests are submitted for asynchronous processing, and every token in them is billed at half price. For agent work that nobody is waiting on, such as evaluation runs, backfills and scheduled jobs, only prompt caching is a larger free lever.

"Every token" includes the ones that prompt caching handles. Prompt caching reuses a repeated request prefix across calls, and it bills tokens as cache writes when the prefix is stored and as cache reads when it is reused. Both categories receive the 50% batch reduction, so the two discounts stack and a team does not have to choose between them. As an illustration, a set of requests whose tokens, cache reads and writes included, would cost $80 when sent synchronously costs $40 as a batch with the same token counts.

What the developer gives up is control over timing. Results arrive asynchronously within 24 hours, and that figure is the point at which the batch expires. It is not a service-level agreement. A chat reply, an in-product assistant or any other response that a person is waiting for should therefore remain a synchronous call.

One product falls outside the arrangement altogether. Sessions run on Claude Managed Agents cannot use batch processing, so a cost forecast for those sessions should not include the 50% reduction, even when the sessions run unattended on a schedule.